**Before and after: untangling swapped IDs in a Claude federation rule for AWS**

A team moving its Claude API Workload Identity Federation setup into scripts pasted three IDs into a draft federation rule, the resource that maps AWS identity tokens to an Anthropic service account. The relevant lines read:

```json
{
  "issuer_id": "svac_...",
  "target": { "type": "service_account", "service_account_id": "wrkspc_..." },
  "workspace_id": "fdis_..."
}
```

Every ID sits in the wrong field, and the prefixes show it. A federation issuer ID begins with `fdis_`, a service account ID with `svac_`, and a workspace ID with `wrkspc_`. The corrected lines are:

```json
{
  "issuer_id": "fdis_...",
  "target": { "type": "service_account", "service_account_id": "svac_..." },
  "workspace_id": "wrkspc_..."
}
```

The `fdis_` value points to the federation issuer that represents AWS STS for the team's account. That issuer is defined like this:

```json
{
  "name": "aws-sts",
  "issuer_url": "https://<uuid>.tokens.sts.global.api.aws",
  "jwks": { "type": "discovery" }
}
```

Discovery mode is the right `jwks` type because the STS issuer URL exposes a public JWKS endpoint.

Scripts send these values to the Admin API. A team that prefers a guided flow can enter the same values in the Claude Console: open `platform.claude.com/keys/workload-identity`, click **Connect workload**, and pick the **AWS** tile. The wizard then registers the issuer and creates the service account and the federation rule.